On the first day of trying Claude Mythos Preview, a developer of a wine-pairing app sees every call fail. His shared request template asks for answers without a reasoning step by sending `"thinking": {"type": "disabled"}`. The Claude API returns a 400 `invalid_request_error` with this text:

```text
"thinking.type.disabled" is not supported for this model. Thinking defaults to adaptive mode when not specified; use "thinking.type.enabled" with "budget_tokens" for extended thinking.
```

The message tells him three things. Claude Mythos Preview does not accept the `"disabled"` type. When a request names no thinking type, the model uses adaptive mode. For extended thinking, the message points to the `"enabled"` type together with `budget_tokens`.

None of those options stops the thinking, because Claude Mythos Preview always thinks. Since he wants less of it, the fix is to drop `thinking` from the template and lower `output_config.effort`.